# How to add a User to an RBAC Group with curl

These steps use the Add RBAC Group Member endpoint of the Claude API. They apply to Claude Enterprise organizations only, and to groups whose source type is not `"scim"`, because membership of groups provisioned by an identity provider cannot be modified via the API.

1. Put the ID of the RBAC Group in the shell variable `RBAC_GROUP_ID`. It fills the string path parameter `rbac_group_id`.
2. Put your key in `ANTHROPIC_API_KEY`. The command sends it as a bearer token in the `Authorization` header.
3. Write the ID of the User as the string `user_id` in the JSON body.
4. Send the request:

```bash
curl https://api.anthropic.com/v1/organizations/rbac_groups/$RBAC_GROUP_ID/members \
    -H 'Content-Type: application/json' \
    -H 'anthropic-version: 2026-10-21' \
    -H "Authorization: Bearer $ANTHROPIC_API_KEY" \
    -d '{
          "user_id": "user_01WxYzAbCdEfGhJkMnPqRsTu"
        }'
```

The `anthropic-version` header is an optional string on this endpoint. The command above sets it to `2026-10-21`.

5. Check the reply. Success comes back as HTTP 200 with a body like this one:

```json
{
  "created_at": "2024-10-30T23:58:27.427722Z",
  "email": "user@example.com",
  "rbac_group_id": "rbac_group_012rppKaSVsmTo6NqRDXQXNF",
  "type": "rbac_group_member",
  "user_id": "user_01WxYzAbCdEfGhJkMnPqRsTu"
}
```

Compare `user_id` in the reply with the value in your request body, and `rbac_group_id` with the value in `RBAC_GROUP_ID`, to confirm that the intended person joined the intended group.